A medical writer keeps getting the same comment from reviewers: half the short forms in her trial protocol are never spelled out. She is drafting with the clinical-trial-protocol skill from Anthropic's anthropics/healthcare GitHub repository, a Claude Code skill that generates preliminary protocols for devices or drugs.

Step 4 of the skill (`04-protocol-operations`) covers this. It tells Claude to write Section 10.14, Abbreviations, at about 30 lines, as a comprehensive list in alphabetical order that includes all abbreviations used in the protocol. Each entry follows the format `Abbreviation | Full Term`.

The skill supplies a sample list, running from AE (Adverse Event) to WOCBP (Women of Childbearing Potential), but labels it as an example. The instruction is to "generate complete list specific to protocol", so her final list has to reflect the terms in her own document rather than copy the sample.